An online bike shop sorts customer reviews with Claude Sonnet 4.6 on Amazon Bedrock. A company-wide cleanup asks every service to adopt Anthropic's October 2026 API revision, and the review sorter is next on the list.

This service should wait until its model changes. On Amazon Bedrock, Claude API version `2026-10-21` is available only for Claude 4.7 and later models. Calls to a model numbered 4.6 or lower, including Claude Sonnet 4.6, keep the API version they use today. How to hold it depends on the integration:

- With an Anthropic SDK, stay on the SDK version currently in use.
- When setting the API version yourself, keep sending the version you send today.

To bring the review sorter onto `2026-10-21`, the shop's developer first switches its Bedrock calls to a Claude 4.7 or later model. Only after that switch does the SDK upgrade or version change follow.